**`keep-names.sh` failed during my Docker Compose upgrade of self-hosted Claude Managed Agents. My habit is to re-extract the archive and start clean. Any reason not to?**

There is one: extracting the archive again would erase any fix you made to the new `docker-compose.yml`. When `keep-names.sh` (the script that records database and volume names in `.env`) or `cp` fails, handle it this way:

1. Save any edits to the new `.env` and `compose.config.yaml`, which get overwritten.
2. Do what the error says. Add database or volume names to the old `.env` only if it asks for them.
3. In the same terminal, rerun only `keep-names.sh` and `cp` from the old Compose directory.

Rerunning every preparation command is the fix for a `tar` failure instead.